**Cancelling or restoring the Team-to-Enterprise upgrade credit**

The monthly usage credit for moving from the Team plan to the Enterprise plan of Claude comes with a recurring monthly charge. An organization admin can cancel the credit together with that charge, or turn them back on. Either action is logged in the compliance activity feed that the Compliance API returns from `GET /v1/compliance/activities`, under the activity type `claude_enterprise_upgrade_credit_updated`.